Amara generates tool definitions for her MCP (Model Context Protocol) server from a spreadsheet that product managers fill in. One column says what to call the HTTP header that a tool argument is copied into. Some cells are blank, and one ends with a stray line break.

That column becomes the `x-mcp-header` value, the name portion of the header `Mcp-Param-{name}`. SEP-2243 (created 2026-02-04, status Final) restricts its form in three ways:

- It MUST NOT be empty.
- It MUST match the HTTP field-name token syntax, `1*tchar`, from RFC 9110 Section 5.1.
- It MUST NOT contain control characters, including carriage return (`\r`) or line feed (`\n`).

A value such as `"x-mcp-header": "Region"` passes. Clients on the Streamable HTTP transport MUST exclude a tool with an invalid value from the `tools/list` result, so Amara validates the column before publishing. For later protocol changes she consults the current MCP specification.